Designing a database table for the Claude keys of a car-wash loyalty app, a developer adds one column called `key_kind` and finds that it can't hold what he needs. "Belongs to a bot" and "works across projects" answer different questions.

The Admin API keeps them apart as well. Every key in its responses has two fields. `principal` is the identity that the key acts as. `scope` is where the key can work, and it has two shapes:

* `{"type": "workspace", "workspace_id": "wrkspc_..."}` for a key limited to one workspace
* `{"type": "organization"}` for a key scoped to the organization, which can work in several workspaces

```python
client = anthropic.Anthropic()

for api_key in client.organization.api_keys.list(limit=10):
    print(api_key.id, api_key.principal, api_key.scope)
```

The table therefore gets two columns. This Python call omits `workspace_id`, because any such filter leaves out organization-scoped keys.